# Pre-mortem: five ways an AWS reorganization could break EFS storage

Before restructuring its AWS accounts, a platform team imagined that the project had already damaged its Enterprise Frontier Safeguards (EFS) setup and listed the likely causes. EFS is in beta, and the team's workspace sends Sealed Safety Data to a customer-owned Amazon S3 bucket.

**1. A new organization policy shut Anthropic out.** The bucket's roles and key could be untouched and writes would still stop. The response is to add Anthropic's AWS account to that policy.

**2. A key sweep caught the wrong key.** Disabling the bucket's KMS key, or scheduling its deletion, makes reads and writes begin to fail until the key is restored. The key must stay enabled as long as the bucket is kept, and a key that was only disabled just needs enabling. The workspace's customer-managed key, if it has one, is a different matter with its own procedure for when it stops working.

**3. A repair turned into a migration.** The team's IAM roles have fixed names such as `anthropic-efs-ingest`. If they are removed, that same setup gets restored, with the deployed file as the reference. Switching to a different setup file is ruled out.

**4. The bucket was deleted and rebuilt under its old name.** Once a workspace has used a bucket, its name shouldn't be reused while its storage destination is still listed in the Claude Console. A replacement is set up as a new bucket with a new name.

**5. The workspace switched buckets with Safety Cases open.** Anthropic might then never read the team's response file. The plan now puts two steps ahead of any change or removal of the bucket: respond to each open Safety Case, and wait for it to close.